A strategy team's internal dashboard has a panel per rival company, with four sub-panels for strengths, weaknesses, opportunities and threats (a SWOT analysis). The developer gets flowing essays from Claude and cuts them apart by hand to fill the panels.

An example template in the prompt can be nested XML, so the hierarchy of the dashboard can be shown to Claude directly. Anthropic's competitor analysis example uses this structure:

```text
<competitor>
  <name>Rival Inc</name>
  <overview>A 50-word summary.</overview>
  <swot>
    <strengths>- Bullet points</strengths>
    <weaknesses>- Bullet points</weaknesses>
    <opportunities>- Bullet points</opportunities>
    <threats>- Bullet points</threats>
  </swot>
  <strategy>A 30-word strategic response.</strategy>
</competitor>
```

The four SWOT elements sit inside `<swot>`, while `<name>`, `<overview>` and `<strategy>` are its siblings under `<competitor>`. The prompt introduces the template with "Output following this example format:" and then names the companies to analyze.